Respiro grew out of Kostiantyn Vlasenko's complaint about other stress management apps. In Anthropic's May 1, 2026 profile he said: "The existing apps could notify me to do some deep breathing at 10:00 PM or whatever. But they didn't understand that I'm stressed right now." The idea for his own app crystallized while he was on vacation in the mountains of western Ukraine.